Elena, a volunteer who looks after a community garden's computers, has downloaded Anthropic's slack-gif-creator skill from the anthropics/skills GitHub repository and wants to know what to install before running its code. The skill is a toolkit of knowledge and utilities for creating animated GIFs optimized for Slack, and its examples are written in Python.

It lists three dependencies, `pillow`, `imageio` and `numpy`, all installed with a single command:

```bash
pip install pillow imageio numpy
```

The skill's own utilities, including `GIFBuilder` from `core.gif_builder`, are imported alongside PIL, the imaging library used for drawing frames. Its core workflow opens like this:

```python
from core.gif_builder import GIFBuilder
from PIL import Image, ImageDraw

builder = GIFBuilder(width=128, height=128, fps=10)
```

Running the `pip install` line first gives Elena the three packages the skill names.